If an organization changes its inline visualizations setting or its LTI course projects setting, the Claude Compliance API reports the earlier and later states as `previous_value` and `current_value`, each true, false or null. To find the record, list activities with `GET /v1/compliance/activities` and read the `updates` of the `ClaudeOrganizationSettingsUpdated` activities. Inline visualizations appear with the `type` `"inline_visualizations_enabled"`, and LTI course projects appear with the `type` `"lti_course_projects_enabled"`.